The last software rollout at Tomás's housing nonprofit fizzled. Nobody owned it, questions piled up in his inbox, and staff kept their frustrations to themselves. He wants the introduction of Claude to go differently.

The Claude for nonprofits admin guide addresses this in Foundation, its first phase, which covers technical setup and access. It offers three tips on people and communication. One is to identify an implementation leader who completes adoption training. Another is to acknowledge challenges early and keep communication open. The third is to establish Slack or Teams channels and office hours, with designated ownership.

Tomás asks the deputy director to lead and take the training. He names likely difficulties at the kickoff meeting. He then opens a Teams channel, schedules office hours, and records who is responsible for each.